**Is it `getFinalMessage()` in the Anthropic TypeScript SDK?**

*I camel-cased the Python name and guessed.*

No. TypeScript drops the "get", so the method is `stream.finalMessage()`. The helper's job is to take a Messages API stream opened with `.stream()` and collect all of its events into one complete `Message` object, but its name can't be derived by changing the casing. Python calls it `stream.get_final_message()`, TypeScript calls it `stream.finalMessage()`, and Ruby uses a different word entirely, `stream.accumulated_message`. Whichever of the three languages you use, the result is identical to the `Message` that the non-streaming `client.messages.create()` call returns.